Setting up the Compliance API gives an organization access to audit and compliance data. This data has key types of its own. Anthropic's two product analytics APIs have their own credentials as well: the Claude Code Analytics API takes a Console Admin API key, and the Claude Enterprise Analytics API takes an Analytics API key with the `read:analytics` scope. Setup instructions for the Compliance API are at https://platform.claude.com/docs/en/manage-claude/compliance-api-access.